Handling errors from the Claude API in C# means naming the exception classes of Anthropic's official C# SDK in `catch` clauses. Examples of those classes are `AnthropicRateLimitException`, `Anthropic5xxException` and `AnthropicApiException`. They sit apart from the client and the message types, in a dedicated namespace called `Anthropic.Exceptions`:

```csharp
using Anthropic.Exceptions; // AnthropicApiException, AnthropicRateLimitException, Anthropic5xxException
```